**New to Claude Platform on AWS. Is auditing of Skills API traffic something Anthropic's dashboard gives me, or something I enable on the AWS side?**

You enable it on the AWS side. On Claude Platform on AWS, requests to the Skills API (the endpoints that create, list, retrieve, and delete Agent Skills and their versions) are audited through the cloud provider's own logs. The specific setting is AWS CloudTrail data events, and you have to turn it on. Agent Skills are a stable feature on Claude Platform on AWS, so a call such as `DELETE /v1/skills/{skill_id}` is an example of the Skills API requests this logging is meant for. Look for "data events" by name when configuring CloudTrail, since that is the event category used for these requests.